An application security analyst comes back from leave to a long list of alerts from the scanners his company already runs, and he has no idea which to fix first. The Claude Security plugin for Claude Code has a triage feature for this, announced in beta on Nov 24, 2026. He gives it the findings from his existing scanners as a SARIF file, which is the format the plugin takes. The plugin checks each finding and returns the ones it judges valid, arranged in fix order. Anthropic attaches two cautions. He should check what the plugin rejects, since the returned list reflects the plugin's judgment of validity. He should also use only a findings list that comes from a source he trusts.